**Zoom SDK minimum version enforcement**

Minimum version enforcement is Zoom's practice of requiring integrations to run an SDK at or above a set version. The versioning and compatibility reference of the Contact Center skill, part of the partner-built Zoom plugin in Anthropic's knowledge-work-plugins GitHub repository, states that Zoom enforces these minimums quarterly and gives advance notice of each enforcement window. The reference warns that an older SDK can stop functioning in production even when the application's code has not changed.